**Using Claude from Japan, Singapore and the wider region**

People in Japan, South Korea, Taiwan and Mongolia can use Anthropic's assistant from East Asia. In Southeast Asia, access extends to Singapore, Vietnam, Thailand, Malaysia, Indonesia, the Philippines, Laos, Cambodia, Brunei and East Timor. To confirm any of these, consult the Claude Help Center article "Where can I access Claude?", which names where Claude can be accessed.